**Q: Created a Zoom user, immediately tried to schedule their meeting, got 404. Why?**

Either the user isn't active or the user wasn't found. That is how the Zoom plugin's "User and Meeting Creation Chain" guide (anthropics/knowledge-work-plugins on GitHub) explains a 404 Not Found during Zoom user and meeting provisioning. Its fix is to wait for activation or to verify the user ID. To wait, the guide suggests polling `GET /users/{userId}` until the status is "active" or listening for the `user.activated` webhook. Its meeting-creation helper turns the status into a message that names both causes:

```javascript
if (error.response?.status === 404) {
  throw new Error(`User ${userId} not found or not active`);
}
```